**Q: I'm new to licensing work. Our vendor gives us a license to "use" the deliverable, and I assumed that also lets us change it and build on it. Would Anthropic's ip-legal plugin read it that way?**

It would not assume so. The `/ip-clause-review` skill in the ip-legal plugin of Anthropic's claude-for-legal repository notes that a license to "use" a deliverable is narrower than a license to "use, modify, and create derivative works." For that reason, its cross-clause consistency step tells Claude to compare the wording of the license grant against the scope of what is actually being licensed and to flag a mismatch. The resulting memo is a draft for attorney review, so a lawyer makes the final call on what the grant allows.